A hobbyist mathematician learns that an olympiad solver has a stage with no time limit. She hopes to use it to survey published papers around a conjecture over several days.

That stage, deep mode in the math-olympiad skill (part of the anthropics/claude-plugins-official repository), is the wrong fit. The skill spells out what deep mode is not: open-ended exploration, literature search, looking up solutions, or multi-day investigation. It assigns that kind of work to a different workflow, named `math-research`.

Deep mode keeps the same assignment as the timed workflow before it. In the skill's words, it is still "solve THIS problem yourself", and the difference it points to is that the clock is removed. Her survey of papers falls under literature search, which deep mode excludes.